**Q: Can `server_tool_results` list any built-in tool, like `read` or `grep`? I'm using `anthropic_beta_bedrock_agent` in the Anthropic Terraform provider.**

No. On that resource, which defines a Managed Agents agent on Amazon Bedrock, `web_fetch.url_sources.server_tool_results` concerns two tools, `web_search` and `web_fetch`. It sets which of their results contribute URLs that `web_fetch` may fetch. The setting can be "all" (the default), "none", or an `only` or `except` list, and each name in a list must be "web_search" or "web_fetch". This example lets search results supply URLs while the results of `web_fetch` itself do not:

```terraform
url_sources = {
  server_tool_results = {
    only = { tools = [{ name = "web_search" }] }
  }
}
```